The anthropics/claude-for-legal Code of Conduct, published in Anthropic's GitHub repository of that name, sets out what counts as unacceptable behavior. It lists harassment, intimidation or discrimination in any form; trolling, insulting or derogatory comments, and personal or political attacks; public or private harassment; and publishing others' private information without explicit permission. A final item covers "other conduct that could reasonably be considered inappropriate in a professional setting."